Buyers at a coffee roastery ask how a lot tasted, yet the assistant never finds `Get_Cupping_Score`. The developer suspects the capital letters. With the regex variant of the Claude API's tool search tool (`tool_search_tool_regex_20251119`), casing is not the cause, because matching is case-insensitive.

The search covers four fields: tool name, description, argument names and argument descriptions. Review each one, then take the `pattern` from the `server_tool_use` block and test it in Python:

```python
import re
re.search(r".*tast.*", "Get_Cupping_Score", re.IGNORECASE)  # None
re.search(r".*tast.*", "Tasting and flavor score for a lot", re.IGNORECASE)  # match
```

Supported models, including the roastery's `claude-sonnet-5-5`, use broad patterns such as `".*weather.*"` and not exact matches. A tool is missed when the pattern matches none of its four fields. Adding common keywords such as "tasting", "flavor" and "quality" to the description makes the function easier to discover.